**Flash cards: cost ratios between Claude models**

**Front:** How do Claude Opus 5.5's token prices compare with Claude Sonnet 5.5's?
**Back:** Each is twice as high, and that includes cache reads.

**Front:** Does a solved coding task therefore cost twice as much on Opus 5.5?
**Back:** Not in Anthropic's SWE-bench Pro subset measurement. A more capable model can finish with less work. Opus 5.5 at `low` effort cost about 7% more per solved task than Sonnet 5.5 at its default, and solved about the same share, inside run-to-run noise.

**Front:** What did Opus 5.5 pay to draw level with Claude Fable 5.2 at `high`, Fable 5.2's Messages API default?
**Back:** A little over half as much. On the 463 of 478 subset problems whose reference solutions also pass with no network access, Opus 5.5 at `xhigh` solved 96.5% for $0.75 USD per solved task, against 96.3% for $1.39 USD.

**Front:** On the 44 DeepResearch Bench II tasks scored for every model (default effort, Messages API), what did 1.5 times the cost per task buy?
**Back:** A 2.4-point lead for Opus 5.5 over Sonnet 5.5.

**Front:** Where did Fable 5.2 land on those 44 tasks?
**Back:** At 2.9 times Opus 5.5's cost with a score 1.9 points lower, and at 4.3 times Sonnet 5.5's cost with no measurable gain.

**Front:** How cheap is a correct GPQA Diamond answer from Claude Haiku 5.5 at its default `medium` effort?
**Back:** About a twentieth of Opus 5.5's cost and about a tenth of Sonnet 5.5's, at 85% accuracy versus 91% for each of them. Haiku 5.5 fits high-volume, latency-sensitive work whose outputs can be checked.